Misuse, out-of-scope questions and inappropriate replies are risks that any team putting a customer service chatbot in front of the public should work to prevent. Building on Claude gives a starting advantage, since it is inherently resilient to such situations. A deployment can still be hardened further with added measures covering what users send in and what the bot sends back, which are called input and output guardrails.